**Q: When people say an MCP server uses a certain "transport", what does that word mean? I thought MCP was just JSON.**

You're right about the JSON, but that only describes the messages. In the Model Context Protocol (MCP), clients and servers talk by exchanging JSON messages, and something still has to carry those messages from one side to the other. That communication channel is what MCP calls a transport.

A transport can be built in several ways. HTTP requests are one option and WebSockets are another. The stdio transport, which uses a process's standard input and output streams, is a third. So when someone names a server's transport, they are telling you how its JSON messages get delivered.